**Claude Code logged that an answer "is no value the key can hold". Does one bad value throw out everything my mod's `settings.read` hook returned?**

No, Claude Code refuses only the key that the line names. The full debug log line reads:

```text
settings.read: the answer for <key> is no value the key can hold; the settings' own value stands
```

It means a `settings.read` hook returned a value that didn't fit that key's schema, for example because of its type or its range. While the value doesn't fit, the key keeps what the line calls the settings' own value, which is the value merged from the settings sources before any hook answered. The hook responsible may be yours or another mod's. Discarding every hook's value is what happens with a different line, `settings.read: refused to the engine`.